MCP support on the Claude Platform grew in two ways on May 19, 2026. MCP tunnels, released as a research preview, made it possible to connect to MCP servers inside a private network. Separately, Claude Managed Agents allowed a developer to update the agent's MCP server and tool configurations associated with a session while that session was active.